**The sample answer for questions in claude-cookbooks' `review-issue` command sends follow-ups to Discord, correct?**

Correct. The `review-issue` command in Anthropic's claude-cookbooks repository has Claude draft replies to GitHub issues, and its example Question Response is a template built around a sample question about the `cache_control` parameter:

```
Hi @username!

The `cache_control` parameter is needed because... [explanation]

For more details, check out the [prompt caching documentation](https://docs.claude.com/en/docs/build-with-claude/prompt-caching).

If you have follow-up questions, our [Discord](https://anthropic.com/discord) is a great place for discussion!
```

The reply has three parts: an explanation, left as a placeholder in the template; a link to the prompt caching documentation at https://docs.claude.com/en/docs/build-with-claude/prompt-caching; and a pointer to https://anthropic.com/discord for further questions.